Trials with participants or sites in the EU fall under the General Data Protection Regulation (GDPR), so participants can access, rectify, erase, port and restrict the processing of their data. Sponsor and sites enter a Data Processing Agreement, processing rests on consent and legal obligations, and a Data Protection Officer is named if required. The protocol states a retention period: a minimum of 2 years after last approval per ICH-GCP, or longer where regulations say so. Anthropic's clinical-trial-protocol skill (anthropics/life-sciences repository) lists these items in Section 10.3.